**`created_at` and `id` on local session messages**

On a message in a Compliance API local session transcript (Claude Enterprise, sessions on users' machines), `created_at` is the timestamp of the inference call from which the message was reconstructed. All messages from one call carry the same value, so consecutive messages often tie, for example a user prompt and the assistant reply both stamped `2026-07-09T14:02:11Z`. Keep the order the endpoint returned and don't re-sort by timestamp. The message `id`, such as `clsm_01J4KpLmNoPqRsTuVwXyZaBc`, stays stable while the turn is retained.